Moving from "using AI" to "delegating to AI" was the goal behind an agent and workflow architecture presented at Code with Claude. How the changes show up in the metrics is part of the same presentation. The speaker who describes the architecture they built is the tech lead of MG-DX, in the session devoted to CyberAgent.